# Refactoring Note: Two Closures for a Managed Agents Client With Custom Tools

Our Rust client for Claude Managed Agents (beta) repeated the `EventSendParams` builder wherever it sent an event. This refactor moves that into `send` and adds `run` on top of it.

```rust
use anthropic::types::beta::sessions::events::{
    BetaManagedAgentsEventParams as UserEvent, EventSendParams,
};

let events = client.beta().sessions().events();
let send = |event: UserEvent| {
    events.send(EventSendParams::builder().session_id(&session.id).events([event]).build())
};
let run = |id: &str, name: &str, input: &serde_json::Value| {
    let output: String = run_custom_tool(name, input);
    send(UserEvent::user_custom_tool_result(id, output))
};
```

`run_custom_tool` is our function. Callers await both closures with `.await?`.

**Which events may reach `run`.** Tool calls come in as `AgentToolUse`, `AgentMcpToolUse` or `AgentCustomToolUse`. Only the last kind is executed by the client. The other two get a reply from us solely when they pause with an `evaluated_permission` of `Ask`, and they never touch `run`.

**The two call sites.** The first is the `AgentCustomToolUse` arm, where a permission of `Allow` means that the tool runs at once. The second is the `UserToolConfirmation` arm: a call that we approved under `Ask` runs after the server echoes our confirmation with `result` `Allow`. Both sites use `run(&call.id, &call.name, &call.input).await?`, and neither runs a call that already has a result.

**Field names to watch when editing those arms.** The identifier changes its name from event to event:

- On the call, it is `call.id`.
- On the `UserToolConfirmation` echo, it is `tool_use_id`, beside `result`.
- On `UserCustomToolResult`, it is `custom_tool_use_id`.

The second call site therefore looks up the stored call by `echo.tool_use_id` and passes that call's `id` to `run`.